A regulatory affairs associate is building a timeline for her team. The last sections of a draft trial protocol were just generated, and her manager wants to know what happens next and in what order.

The clinical-trial-protocol skill, part of Anthropic's anthropics/life-sciences repository, lists five next steps in the example summary that closes Step 4 (operations and statistics):

```
Next Steps:
  1. Proceed to Step 5 to concatenate all sections into final protocol
  2. Review complete protocol after Step 5
  3. Validate sample size calculation with biostatistician
  4. Submit to FDA for Pre-Submission meeting (if applicable)
  5. Submit to IRB for approval
```

Concatenation is needed because Step 4 leaves the sections in separate files. The FDA Pre-Submission meeting is conditional, marked "if applicable". The list ends with submission to the IRB, the Institutional Review Board, for approval.